**Start-up warning for wildcards in variable values**

Bash allow rules are Claude Code permission rules that permit matching shell commands. Claude Code 2.1.323 (November 12, 2026) added a warning at start-up for any such rule that has a `*` in a variable's value. The following rule is an example, because the `*` is the value given to `PORT`:

```
Bash(PORT=* npm run dev)
```